A developer is building a document editor in which Claude calls a tool to save long drafts. The draft is one of the tool's parameter values, and users stare at a still screen while Claude writes it, after which the text lands in a burst.

The pause comes from the default behavior of the Claude Messages API. When streaming a tool call, the API buffers each key and value of the tool's `input` until it is complete, so there can be delays between events while the model generates a value.

The feature that fits is fine-grained streaming, which tool use supports for parameter values. It is switched on with `eager_input_streaming`, and it is enabled on individual tools. The editor's developer can therefore turn on `eager_input_streaming` for the draft-saving tool alone, where the long values occur.